**Page Budget for the First Five Sections of an ic-memo Draft**

The `ic-memo` skill in Anthropic's `anthropics/financial-services` repository lays out a nine-section investment committee memo for private equity deals. Sections I to V compare as follows.

| Section | Length | Contents |
|---|---|---|
| I. Executive Summary | 1 page | Company description, deal rationale, key terms; recommendation and headline returns; top 3 risks and mitigants |
| II. Company Overview | 1-2 pages | Business description, products/services; customer base and go-to-market; competitive positioning; management team |
| III. Industry & Market | 1 page | Market size and growth; competitive landscape; secular trends / tailwinds; regulatory environment |
| IV. Financial Analysis | 2-3 pages | Historical revenue, EBITDA, margins and cash flow; quality of earnings adjustments; working capital analysis; capex requirements |
| V. Investment Thesis | 1 page | 3-5 pillars for why the investment is attractive; value creation levers; 100-day priorities |

Financial Analysis gets the largest allowance of any section in the memo. EBITDA in that section means earnings before interest, taxes, depreciation and amortization, and capex means capital expenditure.

The value creation levers named for the Investment Thesis are organic growth, margin expansion, M&A (mergers and acquisitions) and multiple expansion.

Because the Executive Summary carries the recommendation, headline returns and top risks, a reader meets the memo's conclusion on its first page. The remaining four sections come after the thesis in this order: VI. Deal Terms & Structure, VII. Returns Analysis, VIII. Risk Factors and IX. Recommendation.